A finance operations lead finds that a forecast workbook changed overnight, and the analyst only remembers "asking Claude to tidy a few things." The lead wants the actual order of requests and actions.

Claude for M365 (Claude for Excel, PowerPoint, Word, and Outlook) can send audit telemetry to a custom OpenTelemetry collector that the organization operates. Each user turn produces a tree of spans, which are timestamped records of work. That tree gives an ordered record of each turn's prompt, held on the root `agent.query` span, and of the tool calls that have `agent.tool_execution` spans. An administrator reads those spans in timestamp order to rebuild the analyst's session.

This works in both deployment modes: Claude Enterprise organizations, and direct-provider deployments on Amazon Bedrock, Google Cloud Vertex AI, Microsoft Foundry, or an LLM gateway.